**We want to cover a customer's usage ourselves for a trial period after unlinking them. Possible, or is their record gone?**

It's possible, and the record stays. Unlinking in Linked billing (Claude Platform OAuth, a beta service) ends the connection between the customer's Claude organization and their user profile, the `uprof_…` record in your organization. The profile itself isn't deleted; it shows as **Unlinked**.

To keep serving the customer, send their requests with `bill_to: "self"`. That setting puts the cost on you, so your organization pays for those requests. Requests that try to bill the customer are refused until you exchange the code of a new approval from them.